A paraplanner receives a blurry screenshot of a brokerage account from a client. Two of the share counts cannot be made out. She wants the contents in a clean, consistent form, and she worries that software will fill the gaps with plausible numbers.

The `statement-extract` component of Claude for Financial Advisors, a plugin for Claude Cowork, is designed for this input. It reads one account statement, export, or screenshot and returns the accounts and holdings as a normalized record, meaning a consistent structure whatever the original layout. Every unreadable field is marked rather than guessed. For her screenshot, the unreadable share counts would come back marked, which shows her what to ask the client for. It handles one document at a time.